**Q: Suppose the arguments arrive without the `branch` my tool requires. Can I drop that call silently and wait for a better one?**

Answer it anyway. A custom tool call in Claude Managed Agents (beta, header `managed-agents-2026-04-01`) stays open until it has a result, and that includes calls your code rejects. If `run_deploy` raises `ValueError("branch is required")`, catch it and report the failure in Python:

```python
try:
    text, is_error = run_deploy(tool_input), False
except Exception as error:
    text, is_error = f"Deploy failed: {error}", True
client.beta.sessions.events.send(
    session_id,
    events=[
        {
            "type": "user.custom_tool_result",
            "custom_tool_use_id": call_id,
            "content": [{"type": "text", "text": text}],
            "is_error": is_error,
        },
    ],
)
```

The session receives `Deploy failed: branch is required` with `is_error` true. `call_id` and `tool_input` come from the `id` and `input` of the `agent.custom_tool_use` event. Since the send sits after the `try` block, success and failure both produce a result.